**Q: To save a request, my nightly job caches each Claude Tag Bundle's plugin IDs in a file and edits that copy before pushing. Any downside?**

Yes: the cached copy can remove plugins you meant to keep. In the Claude Tag API (beta, Claude Enterprise organizations only), an update to a Bundle's plugins replaces the entire list, so every plugin absent from the request is removed. If someone added a plugin to that Bundle in claude.ai after your job read the list, the next push takes it out.

Build each update from a fresh read instead. Also guard against a bug that leaves your list with nothing in it, because an empty list removes all of the plugins that the Bundle loads into Claude's Slack sessions.